The headers `anthropic-managed-agents-session-id`, `anthropic-managed-agents-agent-id` and `anthropic-managed-agents-environment-id` let Anthropic attribute usage to a session, an agent or an environment. A self-hosted Claude Managed Agents server sends them on model calls when the Claude API is its inference provider, and no setting disables them. The IDs contain neither a name nor content, although each encodes the time at which your server created it. If `ANTHROPIC_BASE_URL` names a proxy or a gateway, that proxy or gateway receives the headers.